Continuing a conversation with Claude after switching devices is possible across three places: the web, the iOS app and the Android app. A user can start talking to Claude on one and pick the conversation up on another. Anthropic calls this multi-platform support and listed it on July 16, 2024 among the features of the Claude Android app, which it said behaves the same way as Claude on the web and iOS.